**`Notes.Read` or `Notes.Read.All`: which one for OneNote on the local Microsoft 365 connector in Claude Desktop?**

Choose by where the notebooks live. `Notes.Read` lists the notebooks, sections, and pages in the user's own OneDrive and reads a page. `Notes.Read.All` lists and reads the notebooks of a team, a SharePoint site, or another user, where the user can open them. A project team's shared notebook therefore calls for `Notes.Read.All`.

Both are optional scopes outside the standard read set. Each needs admin consent in Microsoft Entra before you list it in the connector's `scope` field, and each requires Claude Desktop 19.9903.0 or later. OneNote isn't available where `azureCloud` is `us-gov-high` or `us-gov-dod`, and a `sensitivityLabels` list in the entry makes the connector refuse every OneNote page.